A logistics company has a dozen AI pilots that work in demos, and its chief technology officer, Tomasz, wants them running in production across the business. His difficulty is that the pieces are of different kinds: ordinary APIs, agents, MCP (Model Context Protocol) servers and large language models (LLMs). He asks whether one controlled way of reaching all of them exists.

The MuleSoft plugin in the Claude marketplace addresses this question. According to its listing, the MuleSoft MCP server "provides governed access to your entire IT landscape", and it names all four kinds of component: APIs, agents, MCPs and LLMs. The stated purpose is "to accelerate production ready AI, at scale." Tomasz can connect it through the "Add to Claude" button on the MuleSoft listing.